How you start using a skill on a Claude Team or Enterprise plan depends on where it came from. One that a colleague sent you directly is off until you switch its toggle on, and it sits under Shared with you. One that was published to the organization or provisioned by the owner gets installed from the directory instead, and belongs to Organization skills. Anything you built or uploaded yourself is filed under Personal skills. All three sections make up the list in Customize > Skills.